Suppose an application calling the Claude API has switched to adaptive thinking, where Claude thinks when the request calls for it, and the team wants its earlier fixed reasoning budget back. If the model is Claude Opus 4.6 or Claude Sonnet 4.6, the migration can be undone. In a Python SDK `client.messages.create` call, the `thinking` argument returns to its former shape:

```python
# Adaptive thinking
thinking={"type": "adaptive"}

# Budget restored
thinking={"type": "enabled", "budget_tokens": 10000}
```

That restored setting is extended thinking, which still works on these two models but carries deprecated status there.